**Worked example: four requests under Lenient Mode**

The Prior Authorization Review Skill in Anthropic's anthropics/healthcare repository produces draft recommendations on prior authorization requests for a payer's reviewer to confirm. Its rubric, `references/rubric.md`, applies rules in a set sequence: step 1 checks provider verification, step 2 checks code validation for CPT/HCPCS and ICD-10 codes, and step 3 evaluates medical necessity criteria. Four hypothetical requests show how the default policy, Lenient Mode, treats each stage.

*Request A* comes from a provider whose NPI, the identifier checked in provider verification, cannot be verified. Step 1 applies, so the recommendation is PENDING, with a request for provider credentialing documentation.

*Request B* has a verified provider but includes an invalid CPT/HCPCS code. Step 2 produces PENDING and asks for code clarification or a corrected submission. Had the invalid code been an ICD-10 code instead, the result would still be PENDING, with the request aimed at diagnosis code clarification.

*Request C* passes both earlier checks, and step 3 begins. One required criterion is rated NOT_MET. The recommendation is PENDING, and the request is for additional clinical documentation. A rating of INSUFFICIENT on that criterion would also pend the case, but the request would be for the specific documentation that is missing.

*Request D* has a verified provider and valid codes, and every required criterion is rated MET. This is the single condition in the Lenient Mode table that yields APPROVE, on the grounds that clinical evidence supports medical necessity.

None of the four receives a DENY recommendation. Each result is a draft that requires review and confirmation by an appropriate professional before it becomes final.